A music label's royalty tool logs two failures that look alike, yet after one its spreadsheet jobs keep working, and after the other they're gone. The tool uses Claude Managed Agents (beta, header `managed-agents-2026-04-01`) with async tools, where the agent starts scripts that reach files, the network and credentials through calls.

The failures belong to different classes. After most stops, such as a refusal or a `billing_error`, scripts stay open and continue with no time limit. The thread stays `running` while they work, so runtime accrues, and interrupting the agent ends them. At the budget, the server ends some scripts itself.

Some errors aren't stops. One example is a `session.error` event that ends the turn because of a safety check by Anthropic. There the server ends the thread's scripts and closes their calls, writing each result with `is_error` set to `true`. The tool should classify the failure before marking jobs alive or dead.